Priya maintains a Model Context Protocol (MCP) server that wraps her company's CI/CD pipelines. A deployment takes many minutes, and when a result is dropped, the client can only call the tool again. She wants to start work now and collect the answer later.

MCP tasks address this need. SEP-1686, a Standards Track proposal created 2025-10-20, introduced the task primitive and a task ID, which augment requests such as tool calls so that a client can query state and results afterward.

Priya should treat SEP-1686 as background reading. It is a historical record of the experimental tasks feature shipped in the `2025-11-25` specification. The draft specification moves tasks out of the core protocol and into the `io.modelcontextprotocol/tasks` extension (SEP-2663). For the requirements she implements, the current MCP specification and its changelog are authoritative.